An engineering manager named Tobias oversees a team that runs on Confluent. Before he recommends a Claude plugin to his developers, he wants an inventory of the Confluent-related pieces it contains.

The listing for the Streaming Skills Plugin in the Claude plugin marketplace names five Confluent skills under "What's included":

- `confluent-cloud-cdc-tableflow` sets up Change Data Capture pipelines on Confluent Cloud.
- `confluent-cloud-flink-sql` writes and debugs Flink SQL for Confluent Cloud.
- `confluent-cloud-provider-integration` guides the setup and validation of a Confluent Cloud provider integration.
- `confluent-skill-creator` creates Confluent-specific skills for external users.
- `confluent-skill-reviewer` reviews a Confluent agent skill in its repository.

Tobias can see a split in this list. The three skills whose names begin with `confluent-cloud-` concern work on Confluent Cloud itself, while the other two concern writing and reviewing skills.